**`between_tools`: valid on Claude Sonnet 5.5, rejected by Claude Opus 5.6**

`between_tools` is a value for the `type` field of the `thinking` parameter in the Claude Messages API. Claude Sonnet 5.5 treats it as an instruction to turn off up-front thinking. Claude Opus 5.6 (`claude-opus-5-6`) doesn't accept the value and answers with a 400 error. Two corrections work: set the type to `"adaptive"`, or leave `thinking` out of the request. Adaptive thinking is on in both cases.

```json
{ "thinking": { "type": "adaptive" } }
```